**The "Claude Code" switch in Claude for Government**

The **Claude Code** switch turns on the Claude Code command-line tool (early access) for an organization in Claude for Government. It sits under **Product availability** on the **Config** page, and a tenant administrator or organization owner sets it. The default is off. As long as it stays off, Claude Code exits right after the user signs in.